A contractor has inherited a half-finished Windows meeting assistant for a sales team. It must listen for typed messages and post a greeting to everyone, and she wants a short map of which call does which job.

The Zoom Meeting SDK's `IMeetingChatController`, as laid out in the Windows chat example of the Zoom plugin for Claude (anthropics/knowledge-work-plugins), exposes four methods. `SetEvent(IMeetingChatCtrlEvent*)` registers a chat event listener. `GetChatMessageBuilder()` returns an `IChatMsgInfoBuilder` for composing a message. `SendChatMsgTo(IChatMsgInfo*)` sends a built message. The fourth is `GetChatStatus()`. With `g_chatController` as the controller pointer and `message` as the text, posting to everyone uses two of them:

```cpp
IChatMsgInfoBuilder* builder = g_chatController->GetChatMessageBuilder();
builder->SetContent(message);
builder->SetReceiver(0);  // 0 = everyone
builder->SetMessageType(SDKChatMessageType_To_All);
IChatMsgInfo* msgInfo = builder->Build();
if (msgInfo) {
    SDKError err = g_chatController->SendChatMsgTo(msgInfo);
}
```

The example also checks `builder` for null before using it.